Kofi, an on-call data engineer, spots a runaway query and tells the warehouse to stop it. The reply looks like success, and he wants to know if that means the query is really gone.

It does not prove that. The snowflake-api skill's reference in Anthropic's claude-tag-plugins repository describes cancellation in the Snowflake SQL API v2 as best-effort:

```
POST /api/v2/statements/{handle}/cancel
```

Here `{handle}` is the statement handle returned at submission, and the endpoint's query parameter is `requestId`. The call returns `200` whether or not the cancellation took effect, so that status code can't be read as confirmation. To see where the statement stands, Kofi can use the status endpoint, `GET /api/v2/statements/{handle}`, which returns `202` while the statement is still running, `200` with data, `422` if it failed and `404` if the handle is unknown or expired.